A routine chart update for a veterinary network's appointment-notes agent fails every time it is retried:

```text
no matches for kind "SandboxTemplate"
```

The agent runs on self-hosted Claude Managed Agents on Google Kubernetes Engine (GKE). This `helm upgrade` error means that GKE removed the Agent Sandbox `v1alpha1` API before the environment was switched to `v1beta1`. The remedy is to reinstall the sandbox chart, but only once `v1alpha1` is absent from this output:

```bash
kubectl api-versions | grep agents.x-k8s.io
```

The reinstall has the same requirements as the move to `v1beta1`:

* A server already running the latest release
* That release's archive, with its images pushed
* Helm 3, or Helm 4.1.1 or later
* Cluster administrator rights
* Automated sync, such as Argo CD's, off until its source matches the changes

Where a staging cluster is available, rehearse there. Sessions get no sandbox while the reinstall is under way.